**Looking at a Claude Messages API response, each thinking block has both `thinking` and `signature`. Which one is the actual reasoning?**

The full reasoning is in `signature`, in encrypted form. The `thinking` field is the part a person can read: with the `display` setting at `"summarized"` it holds a summary of the reasoning, and it can also be an empty string.

```json
{"type":"thinking","thinking":"","signature":"EqQBCgIYAhIM1gbcDa9GJwZA2b..."}
```

That block, with its signature shortened here, shows no text and is still valid, because a signature is present. Blank text isn't limited to one setting either. Any `display` value can produce a block whose `thinking` is `""`, so use `thinking` for what you show and keep `signature` alongside it.